**Comparing the Five matter-workspace Subcommands**

The matter-workspace skill in the ai-governance-legal plugin (Anthropic's claude-for-legal repository) manages separate workspaces for client engagements, called matters. It is invoked as `/ai-governance-legal:matter-workspace`, with the argument hint `<new | list | switch | close | none> [slug]`. A slug is the short name of a matter.

| Subcommand | Takes a slug | Effect |
|---|---|---|
| `new <slug>` | Yes | It creates a workspace, runs a short intake and writes `matter.md`. |
| `list` | No | It lists matters with their status and active flag. |
| `switch <slug>` | Yes | It sets the active matter. |
| `close <slug>` | Yes | It archives the matter. |
| `none` | No | It detaches from any active matter for practice-level work only. |

Both `switch` and `none` act on the `Active matter:` line under `## Matter workspaces` in the practice-level `CLAUDE.md`, the plugin's practice profile. That line alone determines the active matter, with no other state file behind it. After `none` it reads `none — practice-level context only`.

Four spoken requests correspond to the first four rows: "new matter", "list matters", "switch matter" and "close matter". The skill is also meant for any work across multiple clients or matters, and for cases where a substantive skill must know its current matter.

All five share one precondition. If `Enabled` is `✗` in that same part of `CLAUDE.md`, the skill does not run. It tells Claude not to treat this as an error, because in-house users with one client are expected to have it off. Claude is to explain the state and suggest `/ai-governance-legal:cold-start-interview --redo` with a private-practice setting for users who serve multiple clients.